**Who is responsible for removing agent conversation history?**

*My teammate and I disagree. She says we need a delete step for Claude Managed Agents sessions in our workflow. I say the platform must expire transcripts after some number of days. Who's right?*

Your teammate is. In Claude Managed Agents, which is in beta, a session is a long-running interaction and a stateful resource, and its transcript persists until you delete it. It isn't removed on its own, so a transcript you no longer want needs an explicit deletion from your side.

This persistence is noted alongside the product's zero data retention (ZDR) status, which is "Not eligible" apart from self-hosted Managed Agents under Legacy ZDR. The terms apply to `/v1/sessions` as well as `/v1/agents` and `/v1/environments`.